**Setting a collector without signing in through Claude.ai**

When the Office agents add-in authenticates against Amazon Bedrock, Google Vertex AI, or a gateway instead of Claude.ai, the custom OpenTelemetry collector is defined by two keys, `otlp_endpoint` and `otlp_headers`. They can travel in the add-in manifest's URL parameters, in Azure Entra ID directory extension attributes, or in the response from a bootstrap endpoint that the organization hosts. These are the three configuration channels for direct provider deployments. Google Workspace add-ins don't use them and have a separate setup, since the channels cover Microsoft Office only.